`trustBootstrapLocalExec` was added for third-party (3P) deployments in Claude Desktop v1.25927.0 (2026-08-04). That release began asking each user once for consent when the bootstrap configuration, which a bootstrap server delivers, includes settings that run local commands, such as credential helpers and local connectors. Setting the key to `true` accepts those settings for everyone in advance. It defaults to `false` and is accepted only from MDM (device management) or a local configuration file. Version 1.26832.0 renamed it `trustBootstrapDelivery`, and the previous name continued to work.